While building a spreadsheet of inheritance tax rules across states, a paralegal at an estate practice notices a hazard: an empty cell could mean a state has no such tax, or it could mean nobody has confirmed the number yet. Reading both as zero would mislead the attorneys. The marketplace listing for AdvisorWorld Reference Data, a Claude plugin for U.S. state income, estate, and inheritance tax reference data, addresses this directly. According to that listing, five kinds of value stay distinct: missing, uncited, unverified, pending-final, and not-applicable. The listing says these values "are never silently treated as zero." For the paralegal, a value marked pending-final stays separate from one marked not-applicable, so she can carry each status into her own sheet rather than collapsing them into a single number.